`key`, in a Claude Tag `gcp_service_account_key` credential, is a required and secret string whose content is the text of a Google Cloud service account's JSON key file. Its companion `scope` is required as well and takes a single OAuth scope, such as `https://www.googleapis.com/auth/devstorage.read_only`, or several with spaces between them. Both go in the Bundle credential's `auth` object in the Claude Tag API, a beta for Claude Enterprise organizations only.